**Q: The server's `initialize` response has no `extensions` key at all. Can I just try using my extension anyway and hope it understands?**

No, treat the extension as unsupported. On Model Context Protocol version `2025-11-25` and earlier, where extensions are negotiated in the `initialize` handshake, that rule covers two cases: the other side's capabilities omit the `extensions` field entirely, or the field is present but doesn't list the extension you want. A missing field isn't a conformance failure on these versions, since it is outside the published schemas and support for it is optional.

In both cases, follow graceful degradation, MCP's rule for mismatched support. As the side that supports the extension, you either fall back to core protocol behavior or, when the extension is mandatory, reject the request with an appropriate error.